A game studio uses Claude to draft dialogue for side characters. Its workspace data is encrypted with a key in AWS KMS, but the studio is moving to Google Cloud and wants to point the same workspace at a key held there.

A customer-managed key (CMEK), meaning a key from your own key management service that Anthropic uses to encrypt your data, is attached to a workspace permanently. It can't be detached, and it can't be swapped for another key. On Claude Platform, the way to use a different key is a new workspace. The studio creates its Google Cloud KMS key, registers it with Anthropic, creates a workspace, attaches the new key, and moves its traffic over.

Routine rotation is a different matter. Rotating the key material within the same key is supported, so that needs no new workspace.